**Seeing an SSO provisioning mode switch in the Claude Compliance API**

Values like "LOGIN_ONLY", "JIT_PERMISSIVE", "JIT_ADVANCED", "SCIM_PERMISSIVE" and "SCIM_ADVANCED" are examples of an organization's single sign-on (SSO) provisioning mode. If the organization moves from "JIT_PERMISSIVE" to "SCIM_PERMISSIVE", the feed at `GET /v1/compliance/activities` can report the earlier value in `previous_mode` and the later one in `new_mode`. Either string may be missing or null. The Claude Compliance API files this event under the type `org_sso_provisioning_mode_changed`.